Permission rules that are shared across a project got a place to be saved in Claude Code version 0.2.67. Claude Code is Anthropic's coding tool that executes routine tasks, explains code and handles git workflows from natural language commands. The location for these shared rules is the `settings.json` file inside the `.claude` directory, written `.claude/settings.json`.